Claude needs a way to mark that an answer is complete even when the max tokens limit has not been hit and no stop phrase has appeared. On Google Cloud's Vertex AI, after output such as "Quantum mechanics is a form of computing.", Claude can emit a marker that does not show up as readable text. This marker of a natural conclusion is called the end-of-sequence token.